**Scrolling in the Claude Code `/diff` pane**

The `/diff` pane in Claude Code, which shows the session's uncommitted changes, keeps its header, file list and toggles in place while the content scrolls. The mouse wheel moves the hunks three rows a tick. When the wheel is over a file list longer than its eight rows, it moves the list one file a tick. Clicking a row puts that file's hunks at the top. The keys `ctrl+up`/`ctrl+down` and `opt+up`/`opt+down` scroll the list, and `ctrl+x b` moves the comparison base on.